A consultant is moving to a new laptop and wants her pitch slides and mockups from Claude Desktop to come along with the rest of her work, without rebuilding them by hand.

Export and import handle this. In third-party (3P) deployments, Claude Desktop v18.19841.1 (2026-12-01) changed `claudeAiImport.exportEnabled` so that an export also holds designs and slide decks, a capability in beta. On the new laptop, import brings them if that computer allows them and she chooses "Import as my own".

Two limits matter to her. The imported designs and decks arrive without comments or script-saved data. And if she later removes that import, they are deleted, together with any changes she made since.